Each contract that an in-house legal team automates speeds up the business that the team serves. Anthropic's customer case study cites this as the reason in-house teams were the quickest adopters of Spellbook, a legal AI product built mostly on Claude models that is also used by law firms. "They were just waiting for something that actually worked" is how Spellbook's CEO, Scott Stevenson, explained their response.